A hotel group's supervisor console, written in PHP, attaches to Claude Managed Agents sessions that other teams' apps started. Some of those agents pause until their tool calls are answered, others keep going, and the console guesses which is which from a hand-kept list.

The list is unnecessary. The difference is async tools, a create-time setting that lets the agent keep working while calls run and changes how a client must answer them. Session responses include an `async_tools` field, so code that handles a session it didn't create should check that field and see whether its type is `enabled` or `disabled`.

One exception matters to this console. A self-hosted Claude Managed Agents server leaves the field out, and reading it there throws an error in the Java, C# and PHP SDKs. If a property runs such a server, the console must not read `async_tools` on its sessions.